Programmatic Tool Calling (PTC), the Claude API capability where Claude writes code that calls tools in the Code Execution environment, is an ideal fit for tasks combining many tool invocations, large results and a sequential dependency chain. The Claude Cookbook PTC tutorial (November 24, 2025) illustrates this with expenses. Each employee may have 100+ line items to fetch, parse and aggregate, and the `get_custom_budget` lookup tool can only be called once the expense analysis shows who exceeded the standard $5,000 quarterly travel budget.